**All my workflow runs are paused right now. Can I use the lull to change the session's agent?**

Not yet. In Claude Managed Agents (beta), changing a session's `agent` through `sessions.update()` returns 400 with `workflow_run_open` whenever any dynamic workflow run (a multi-thread job the agent started) is open, and a paused run is still an open run.

Sending a `user.interrupt` won't get you past the error, since an interrupt ends no run. You have two ways through: ask the agent, in a `user.message`, to stop its runs, or wait for `workflow_run.status_ended` from every run. Waiting is unreliable in your situation, because a paused run might not end by itself.